**Identifying a Cloud KMS key when adding it in Claude**

After a Google Cloud KMS key has been created and shared with Anthropic for customer-managed encryption keys (CMEK), one string passes to whoever adds it in Claude. For a key in `us-east5`, this command returns the string:

```bash
gcloud kms keys describe <your-key-name> \
  --project=<your-project-id> \
  --location=us-east5 \
  --keyring=<your-keyring-name> \
  --format="value(name)"
```

Google Cloud console users get the same value from **Copy resource name** under the key's **Actions** menu. It spells out project, location, key ring and key:

```text
projects/<your-project-id>/locations/us-east5/keyRings/<your-keyring-name>/cryptoKeys/<your-key-name>
```

This string is the key's full resource name.